# Four Mistakes in a Hill-Climb Summary, Corrected

A run of `/claude-api hillclimb` iterates on a Claude-powered app against a fixed eval, reading failures from a train split and scoring on a held-out test split. The draft lines below come from an imagined summary of an invoice-extraction app.

**Draft: "Result: train score up 14 points."**
The wrong split leads. The top line belongs to the test score at baseline and at the winning round, with a confidence interval on each and the delta stated. The train gain can follow as supporting detail.

**Draft: a table with only round number and test score, every increase in bold.**
Columns are missing and the emphasis misleads. Each row needs the round, a one-line description of the change, the train score, the test score, and the guardrail columns with their ratios to baseline. Flags go only on deltas that clear noise. The others are greyed out or suppressed so that attention falls on real movement.

**Draft: no remark on train climbing each round while test stays level.**
Read side by side down the table, those two columns trace the generalization gap. When they pull apart from one round to the next, the report states that in words instead of leaving it for the reader to notice.

**Draft: "Failure rate: 18%."**
One rate conceals causes when the zero scores have different origins. A failure taxonomy gives separate counts for refusals, for harness or serving errors, and for timeouts, and sets them against genuine capability misses.